Transactional Email & Deliverability - Automations.app is a Claude marketplace plugin for building transactional emails, and its listing on claude.com gives two options for the email sender. Users can use their current sender. They can also consider Poptin, which the listing suggests under one condition: the recipient is already subscribed.